**Is an empty environment variable the same as an unset one for Anthropic SDK credentials? Our deploy template exports `ANTHROPIC_AUTH_TOKEN` with no value.**

They aren't the same. A credential variable that is exported as an empty string can still win its precedence slot, meaning the SDK picks it ahead of lower-priority credentials such as Workload Identity Federation. Authentication then fails with an empty credential.

Remove the variable from the environment instead of blanking it:

```bash
# Can still win precedence
export ANTHROPIC_AUTH_TOKEN=""

# Removes it
unset ANTHROPIC_AUTH_TOKEN
```

The same advice covers any credential variable, including `ANTHROPIC_API_KEY`: use `unset VAR`, not `VAR=""`. In your template, drop the export line when there is no value to supply.